**`Claude Code returned an error result`**

This message appears in both the Python and TypeScript Claude Agent SDKs when the Claude Code CLI reported an error result before exiting. It takes the place of the process-exit error:

```
Claude Code returned an error result: <the CLI's own error report>
```

Everything after the colon is the CLI's account of what went wrong. Start debugging from that text, not from the fact that the process exited.